**I'm new to Claude Enterprise admin keys. My script publishes a plugin version and then looks it up. Should I juggle two keys, one for writing and one for reading?**

One key is enough, because an Enterprise Admin API key can carry several scopes. Ask your primary owner to create it with both `write:plugins` and `read:plugins`.

You need both because in the Plugins API write access does not include read access. Your upload, `POST /v1/organizations/plugins/{plugin_id}/versions`, is covered by `write:plugins`. The follow-up lookup, `GET /v1/organizations/plugins/{plugin_id}/versions/{version}`, is a read, and `write:plugins` grants no reads. Any integration that uploads a plugin and then reads it back needs that same pairing of scopes.